Marta maintains a bot for an online fitness studio. She wants it to arrive in each class with its own video on, its audio connected and unmuted. The Zoom plugin's video-sdk/linux skill, in the anthropics/knowledge-work-plugins repository, sets these choices at join time for the Zoom Video SDK for Linux. They are fields on `ZoomVideoSDKSessionContext`, the structure passed to `joinSession`:

```cpp
session_context.autoLoadMutliStream = true;
session_context.videoOption.localVideoOn = true;
session_context.audioOption.connect = true;
session_context.audioOption.mute = false;
```

`videoOption.localVideoOn` turns on local video, `audioOption.connect` connects audio, and `audioOption.mute = false` leaves the bot unmuted. One detail is easy to "fix" by accident: in the skill's code the first field is spelled `autoLoadMutliStream`, with "Mutli" rather than "Multi". Marta copies it as written and assigns all four values before she calls `video_sdk_obj->joinSession(session_context)`.